**Q: Our agent runs in a container on a remote server. Do we have to redesign the whole Agent Skills integration compared with a desktop agent?**

Only discovery has to change. An agent in a container or on a remote server can't reach the user's local filesystem, so it can't find skills by scanning the user's home directory the way a local agent does. How you get skills to it depends on their scope: project-level skills arrive with a cloned repository, user-level and organization-level skills must be provisioned from an external source, and built-in skills can ship in the deployment artifact.

After the skills are available to the agent, the remaining lifecycle is the same as for a local agent: parsing each `SKILL.md`, disclosing the skills to the model, and activating them.